**Wait for `idle` before archiving a Claude agent session**

Before archiving or deleting an agent session that is still working, bring its status to `idle`. Archiving or deleting is the last step, and it's only for sessions that are no longer needed. To get there, send an interrupt, hold back any `user.message` event afterward, and wait for the status to change. The event to send is `user.interrupt`. This sequence is the way to stop a running Claude Managed Agents session on Claude Models on Google Cloud (Anthropic managed), where Anthropic operates the Claude API and cutting off the creator's Google Cloud access leaves the session active.